"Skills explained: How Skills compares to prompts, Projects, MCP, and subagents" is an Anthropic guide dated March 5, 2026, and filed under two products, Claude apps and the Claude Platform. It breaks down each building block of Claude's agentic ecosystem, explains when to use which one, and shows how to combine them into agentic workflows. The guide addresses people building workflows in Claude Code, creating enterprise solutions with the API, or working on Claude.ai.